# Troubleshooting custom connectors in Claude

A custom connector is a remote Model Context Protocol (MCP) server added to Claude by its URL. These entries cover network reachability and organization permissions.

**The server answers from my computer, but Claude can't reach it.**
Claude connects to the server from Anthropic's infrastructure. Confirm that Claude can reach the server from the public internet on port 443.

**The server sits behind a firewall.**
Anthropic publishes outbound ranges on its IP addresses page. Allow those ranges so that Claude's connection gets through.

**The server runs on our private network and isn't open to the internet.**
If your organization is on an Enterprise plan, see whether an MCP tunnel fits the setup. MCP tunnels are the option to examine for servers that run inside a private network.

**I'm on a Team or Enterprise plan and can't add a custom connector.**
Check your role. On these plans an Owner adds the connector for the whole organization, and members then connect with their own accounts. Enterprise plans allow one more group to add it: members whose custom role includes managing the organization's libraries. A member who holds neither role can't add a custom connector and needs to ask an Owner.

**An Owner says the connector is added, but I don't know where it is.**
A connector added in organization settings shows up in each member's list at claude.ai/customize/connectors/yours, where it's labeled as custom. Find it there. If it shows **Connect**, click that, and sign in if the server asks you to.